Marcus builds an internal dashboard for a logistics company. It shows what each Claude API session is doing, and today a script refreshes it by asking about every session once a minute. He would like the board to change when something actually happens.

The Claude API's beta webhooks fit, because they define event data types for these points in a session's life:

- Created: `BetaWebhookSessionCreatedEventData`
- Pending: `BetaWebhookSessionPendingEventData`
- Running: `BetaWebhookSessionRunningEventData`
- Idled: `BetaWebhookSessionIdledEventData`
- Requiring action: `BetaWebhookSessionRequiresActionEventData`
- Updated: `BetaWebhookSessionUpdatedEventData`
- Archived: `BetaWebhookSessionArchivedEventData`
- Deleted: `BetaWebhookSessionDeletedEventData`

Marcus can map each of the eight types to a change on his board, for example highlighting a row when a session requires action. To find the right row, he reads `session_id`, since the generic `id` field is deprecated in favour of the field named for the event's resource.